`event_deltas[]` is validated when a Claude Managed Agents stream request asks for live previews, which are events delivered while the model is still generating. The allowed values are `agent.message` and `agent.thinking`, and there are no others. Two mistakes produce a 400 response: naming a different event type, such as `agent.tool_use` or `session.status_idle`, and sending more than 100 values in one request. This Python SDK call uses both valid values:

```python
stream = client.beta.sessions.events.stream(
    session_id=session.id,
    event_deltas=["agent.message", "agent.thinking"],
)
```